The Anthropic API (1P) configuration of the Claude for M365 add-in, where users sign in with Claude accounts, always requires `pivot.claude.ai`, `claude.ai`, `hcaptcha.com` and `*.hcaptcha.com`, `assets-proxy.anthropic.com`, `api.anthropic.com`, `appsforoffice.microsoft.com`, and `ajax.aspnetcdn.com`. The third-party platform (3P) configuration, which uses Microsoft Entra ID sign-in and inference through an LLM gateway, Amazon Bedrock, Vertex AI, or Microsoft Foundry, always requires `pivot.claude.ai`, `claude.ai/api/`, `appsforoffice.microsoft.com`, `ajax.aspnetcdn.com`, and `login.microsoftonline.com`. Other domains are optional or depend on the features and connection path in use.